Doubt about whether an older Claude model is merely superseded, meaning still served but with a newer family member, or actually retired or deprecated is settled by consulting the model-deprecations page at https://platform.claude.com/docs/en/about-claude/model-deprecations.md. Claude is directed there whenever it cannot tell the two apart while reviewing a pull request with the Claude Cookbooks `model-check` command, which is defined in `.claude/commands/model-check.md`.